**My Zoom integration runs perfectly on my own account and breaks for a customer. What usually causes that?**

The Zoom plugin's Token and Scope Troubleshooting guide says a "works on my account" failure usually comes down to one of four causes. The other account may be on a different plan or have different features enabled. The user may lack an admin role or privilege. The endpoint may require an `:admin` scope while the token carries only a user scope. Or the code may be using the wrong `me` semantics for its app type; `me` is the path segment seen in calls such as `GET /v2/users/me/token?type=zak`.